`retry-after` is the header that the Anthropic Go SDK consults for the length of the gap between two attempts at a request. The SDK waits as long as the header says before trying again. Without it, the wait comes from a short exponential backoff. With the default of two retries, a single call such as `client.Messages.New()` can include up to two of these waits, and a timeout on the call's context does not start over when a request is retried.